Grant applications in a nonprofit's writing tool are drafted with Claude Sonnet 5.5 and reviewed with Claude Opus 5.5 in the same conversation. Between the stages, the code tidies the applicant's opening brief. The developer assumes the stronger model takes the earlier reasoning as it comes, since Claude Opus 5.5 reads Claude Sonnet 5.5's thinking.

Readability settles only the model check, the first of two tests that preserved thinking applies to a replayed `thinking` block on the Claude API. The second is the prefix check, which asks whether the conversation before the block is unchanged, and a model that reads another model's block runs that check on it too. Moving a conversation up does not clear an edit made before the switch, so the tidied brief breaks the prefix at review time.

The brief should stay as first sent, with any corrected version appended as a new message.